A service desk manager copies every proposal by hand into a ticket, then into the task board, then into team chat. He wonders whether any of that can be skipped. The `/change-request` skill in Anthropic's Operations plugin works standalone, and it does more when connectors link it to other tools:

- **ITSM tool connected** (placeholder `~~ITSM`): it creates the change request ticket automatically and pulls the change advisory board schedule and approval workflows.
- **Project tracker connected** (`~~project tracker`): it links related implementation tasks and dependencies and tracks change progress against milestones.
- **Chat tool connected** (`~~chat`): it drafts stakeholder notifications for the communication plan and posts change updates to the relevant team channels.

Each set of actions depends on its own connector. The skill points to `CONNECTORS.md` for unfamiliar placeholders and for checking which tools are connected.